**Do users need to restart Claude Desktop to trim stored configuration?**

No restart is required for an app that is already open: it reduces its locally saved Enterprise Admin Console configuration the next time it checks for changes, by default on a 10-minute interval. A closed app waits until a launch in which the configuration downloads. This timing, which applies to Claude Desktop 2.7032.0 and later (earlier releases ignore the setting), begins once an administrator turns on **Keep only your organization ID and restrictions on disk**.